Several different causes can share one Claude API error `type`, so some errors add a narrower label that singles out one cause. Not every error has this label, and new ones may be introduced, so a handler needs a fallback to the `type` or HTTP status for absent or unknown values. The label is called an error code. It is found at `error.details.error_code`, and the full list is under `ErrorDetails` in the API reference.